Rather than guess, a backend developer at a payroll chatbot company wants to see with his own eyes that the just-created employee organization has picked up the retention policy it was supposed to inherit.

The Claude Console shows this. His company created an internal organization (the separate one for staff use of Claude) to get Enterprise Frontier Safeguards (EFS), a beta feature, and Legacy zero data retention (Legacy ZDR) is being copied to it. To check on the copy, he does the following:

1. Switch to the internal organization in the Console.
2. Reload its Data retention page at https://platform.claude.com/data-controls/retention.
3. Read the value under **Policy for new workspaces**.

**Anthropic managed** means Legacy ZDR isn't on yet, and requests sent from the organization in the meantime are retained. **Legacy ZDR** replaces that value once it's on. If it doesn't turn on, he asks the company's Anthropic account team.